`ffplay`, FFmpeg's player, can play raw YUV and PCM files captured with the Zoom Meeting SDK on Linux, provided that the format is specified explicitly, since raw files have no headers. The Linux reference in the partner-built Zoom plugin (`anthropics/knowledge-work-plugins`) gives these commands, noting that the video dimensions should be adjusted to match the output:

```bash
# Play YUV video
ffplay -video_size 640x360 -pixel_format yuv420p -f rawvideo video.yuv

# Play PCM audio
ffplay -f s16le -ar 32000 -ac 1 audio.pcm
```